The **Skill and plugin security scanning** switch in the Enterprise Admin Console turns on skill scanning, the check for malicious skills and plugins, for Claude Desktop on third-party (3P). To set it, an administrator opens **Organization settings**, goes to the **Capabilities** page under **Desktop 3P**, turns on the switch under **General restrictions**, and clicks **Save changes**. The same switch appears in a group's permission policy, where it overrides the organization's setting for that group. The app picks up the change at its next configuration check, with no relaunch.